"Compared to what?" asks Marco, who owns a bicycle repair shop and has just agreed to receive a growth briefing every week. He wants to know whether week six will still be measured against week one. In Anthropic's Small Business plugin, the marketing-monday skill answers this with a rolling baseline, meaning the point of comparison moves with each run. Every scheduled run compares against the previous run and then rolls the baseline forward, so week six is compared with week five, and week six becomes the baseline for week seven. The skill's stated reason is that "change only means anything against a baseline." Marco's brief therefore reports what moved since the last time it ran.